**Lab exercise: rebuild an API response model for `claude-opus-5-6`**

This exercise uses the Anthropic Python SDK and Pydantic with structured outputs, the Claude API feature that holds Claude's response to a JSON schema sent in the request.

**Task.** Write the models for a response body that meets this specification:

1. `status` is a string.
2. `data` is an object with one string, `message`.
3. `errors` is a list of objects that each have the strings `code` and `detail`. It is optional and defaults to `None`.
4. `metadata` is an object with one string, `request_id`.

Then request a body for a request with an invalid email and print the result.

**Solution, part one.** Items 2, 3 and 4 each need a nested class, and the top-level class ties the four fields together.

```python
from pydantic import BaseModel


class Payload(BaseModel):
    message: str


class APIError(BaseModel):
    code: str
    detail: str


class Metadata(BaseModel):
    request_id: str


class APIResponse(BaseModel):
    status: str
    data: Payload
    errors: list[APIError] | None = None
    metadata: Metadata
```

**Solution, part two.** Send the request with `parse` and read the parsed result.

```python
client = Anthropic()

response = client.messages.parse(
    model="claude-opus-5-6",
    max_tokens=1024,
    output_format=APIResponse,
    messages=[
        {
            "role": "user",
            "content": "Write an API response: request req_2abc3def has an invalid email.",
        }
    ],
)

print(response.parsed_output)
```

**Marking guide.** Award one point for each of the following. The `errors` line has both `| None` and `= None`, since `errors: list[APIError]` alone would not meet item 3. The fields `data` and `metadata` refer to their own classes and are not flat strings. The call is `client.messages.parse`. The printed value is `response.parsed_output`.